**Removing flicker in Claude Code without changing renderers**

Some terminals, Emacs `eat` among them, support synchronized output but aren't auto-detected by Claude Code. A user of one of these may see flicker and nothing else wrong, and may prefer not to move to fullscreen rendering, which replaces native scrollback with scrolling inside Claude Code. Under those conditions, with flicker as the sole symptom and a terminal that does support synchronized output, the flicker can be stopped on the existing renderer by setting `CLAUDE_CODE_FORCE_SYNC_OUTPUT=1`.